**I'm fairly new to running IT here, and we're on a Team account. A colleague told me that organization-wide MCP servers for Claude Code aren't limited to Enterprise and that we can use them too. Is that correct?**

Your colleague is right. The feature is Claude Code's `managedMcpServers` managed setting, and it applies to three account types: Team, Enterprise and API. It is aimed at IT and admins, so it falls within your role. With it, an organization provides the same HTTP or SSE MCP servers to every Claude Code user from day one. You write the entries in the same shape that `.mcp.json` uses, keeping in mind that entries naming a command to run are skipped.